Leila's guard is supposed to stop database migration commands in Claude Code whenever a status script reports trouble. One afternoon the script hung, her code never answered, and the migration went ahead under the team's normal allow rule.

That is the defined behavior for a Claude Code mod's `tool.check` hook, the function that handles Claude Code's decision about whether a tool call may run. If the hook throws or times out, the call gets the decision it would get without the mod.

To refuse the call in that case, Leila chains a `.catch` handler onto the registration that `on` returns and has it return a denial in this shape:

```javascript
{ decision: 'deny', reason: 'the reason' }
```

That handler is separate from any `try`/`catch` block written inside the hook.